**A `skills/list` entry**

Each entry in an MCP server's `skills/list` result describes one skill for Claude. It has three members: `uri`, the address of the skill's `SKILL.md` file; `frontmatter`, an object; and `resources`, an array of the skill's files. Claude compares `uri` values as exact strings.

```json
{
  "uri": "skill://pdf/SKILL.md",
  "frontmatter": { "name": "pdf", "description": "Fill PDF forms" },
  "resources": [
    {
      "uri": "skill://pdf/SKILL.md",
      "digest": "sha256:ee6024f82b2b67a88a67e49b6a8e90d82ce5084f5e5df5cb26c7a3c6d392b3ae",
      "size": 89
    }
  ]
}
```